# How Claude Code Chooses Among Many Skills

A skill in Claude Code is a set of instructions kept in a `SKILL.md` file under a `.claude/skills/` directory, loaded on demand when Claude determines it is relevant. Selection works from a short listing. Claude reads the name and description of every skill it has discovered, picks one, and only then does that skill's full content enter the context. Skills that are not chosen keep their bodies out of context, but a monorepo with skills in many directories can still produce a very long listing.

The length of that listing depends on the directory where the session begins.

A session launched in a subdirectory such as `packages/api/` sees the skills of that directory, those of each parent directory up to the repository root, and those at the user and enterprise levels. If a sibling is added at launch, as in `claude --add-dir ../shared`, the sibling's skills join the list.

A session launched at the repository root begins with the root skills and gains the skills of each subdirectory Claude touches as it works. In a large codebase the total can reach the hundreds.

Size matters because the two parts of a listing entry are treated differently. Names always load. Descriptions do not: with many skills present, some lose their descriptions entirely, and with them the keywords Claude would use to judge whether the skill applies. Authors should therefore write short descriptions that open with words a request is likely to contain, for example "writing or modifying tests in `packages/api/`".